**The `/plugin` Discover tab pin**

The Discover tab of Claude Code's `/plugin` command pins an uninstalled plugin above the other results when the plugin's relevance signals, defined in `marketplace.json`, match the session. An annotation names the matching signal, for example `suggested for this directory` or `suggested for terraform commands`. The pin shows once, the first time the user opens the tab while the signals match. Claude Code notes this in `~/.claude.json`, and each later opening of `/plugin` on that machine lists the plugin in normal order.